# Code review: a nightly Claude Code job on Amazon Bedrock

The pull request adds this script, which runs on a machine set up for Amazon Bedrock and reaches it through the team's LLM gateway.

```bash
export CLAUDE_CODE_DISABLE_EXPERIMENTAL_BETAS=1
claude -p "Fix lint errors and run the tests" --permission-mode auto
```

**Comment 1, the flag: approved.** On Bedrock, `--permission-mode auto` is how a `claude -p` run starts in auto mode, where a classifier reviews actions instead of a person. It works the same on Google Cloud's Agent Platform, Microsoft Foundry, and a Claude apps gateway. Should the job move to the Agent SDK, the equivalent is `permission_mode="auto"` in Python or `permissionMode: "auto"` in TypeScript.

**Comment 2, the export: please confirm intent.** Claude Code can ask the server to perform auto mode's review. Before February 16, 2027, this variable set to `1`, with `CLAUDE_CODE_AUTO_MODE_SERVER` left unset as it is here, stops Claude Code from asking, apart from the exceptions documented for disabling pre-release capabilities.

**Comment 3, the gateway: test it if you remove the export.** Once the server is asked, each reviewed action needs a verdict. If the gateway cuts a response off before the review results arrive, or garbles them so that Claude Code can't read them, the action is denied and never runs unreviewed. Direct Anthropic API connections have one more cause, a server check that fails or times out, which doesn't apply to this job.

**Comment 4, the contingency.** If the gateway blocks server review, its owners must pass the review request and results through. Until they do, respond to denials by switching the job to Manual mode with `--permission-mode manual`. A `-p` run can't prompt anyone, so add allow rules for the edits and test commands it needs.